A support desk tool kicks off an investigation whenever a ticket is escalated. Its webhook handler makes two requests back to back, one to open the conversation and one to send the opening instruction, and the developer would like just one.

In Claude Managed Agents, the optional `initial_events` array on session creation collapses those steps into a single call. The events are sent at creation and processed in list order. Using the Python SDK:

```python
session = client.beta.sessions.create(
    agent=AGENT_ID,
    environment_id=ENVIRONMENT_ID,
    initial_events=[
        {"type": "user.message", "content": [{"type": "text", "text": "Investigate the escalated ticket."}]},
    ],
)
```

A non-empty list starts the agent loop right away, so the session is created directly in `running` and never passes through `idle`. The handler should check `status` on the create response and not wait for an `idle` to `running` transition. Only `user.message` and `user.define_outcome` events are accepted, up to 50, and if any event fails validation no session is created.